EFS on Amazon Bedrock is obtained through AWS. Enterprise Frontier Safeguards is Anthropic's beta Zero Data Retention (ZDR) offering that normally writes encrypted safety data to a bucket you own, and on Bedrock it is not currently available to an organization that has a Business Associate Agreement (BAA) with Anthropic. Claude Opus 5.6 is handled differently on this platform: EFS might not write that model's data to your bucket, and eligible customers can qualify for ZDR on it with no bucket.